**Q: Procurement only lets us buy through AWS or Microsoft. Did Claude Haiku 5.5 launch there, or do cloud customers have to wait?**

There was no wait. When Claude Haiku 5.5 (`claude-haiku-5-5`) launched on October 7, 2026, it was offered through five channels:

- Claude in Amazon Bedrock
- Claude Platform on AWS
- Claude in Microsoft Foundry
- Claude Models on Google Cloud (Google managed)
- the Claude API

That gives you two AWS routes and one Microsoft route. One platform difference matters if you use computer use with Claude Haiku 5.5: Amazon Bedrock takes `computer_20251124`, while the Claude API and Google Cloud take the `computer_toolset_20260801` toolset.